**I'm about to stop for the day and want to leave Claude a clear note for next time. Does the Remember plugin have a way to do that on purpose?**

It does. The Remember plugin for Claude Code provides a slash command for this. Before you end your session, run:

```
/remember
```

The command creates a concise handoff document for the next session, capturing your current project state, the next steps and important context. It works in addition to the plugin's automatic memory: sessions are already saved and restored through hooks, so a new session has context from your previous work even if you skip the command.